A nonprofit's donor-research agent runs on Claude Sonnet 5.6 through the Claude API, and the finance lead asks for a guarantee that no run can go past a set number of tokens. The developer had planned to point at the beta task budget, the token allowance set in `output_config.task_budget` with the `task-budgets-2026-03-13` header. That setting cannot serve as the guarantee. In the Messages API a task budget is advisory: Claude Sonnet 5.6 paces itself against it, but the API does not stop generation when the budget runs out, and the model may go over to finish an action that would be disruptive to interrupt. The enforced limit is `max_tokens`, which caps each individual request and cuts the response off with `stop_reason: "max_tokens"`. The developer sets both values, using the budget as a target and `max_tokens` as the ceiling on each request.